A pre-warm request is a Claude Messages API call made only to load content into the prompt cache. It sets `max_tokens: 0`, includes a `cache_control` breakpoint (the marker for where the cached prefix ends), and goes out before any user triggers a real request. The content loaded is the system prompt or the tool definitions. With that content already cached, the first user interaction can avoid some of the latency penalty of a cache miss, which lowers time-to-first-token (TTFT), the wait before the response begins.